Session size, and not a mistake in the request, is behind one Compliance API 400. When a session that ran on a user's machine (a local session) is very large, a page of its transcript may be too large to read, and the local session messages endpoint refuses the call although the parameters are correct. Sending the identical request again is the wrong response. A client recognizes the case by checking `error.details.error_code` for the value `transcript_page_read_limit_exceeded`.